A young meal-kit company has about forty support messages that someone has tagged by topic. Its only developer looked into training a classifier and found that forty examples were nowhere near enough. Paying people to tag thousands more is out of budget.

Limited labeled training data is a key sign that an LLM such as Claude suits the job better than traditional machine learning (ML). Traditional ML processes require massive labeled datasets. Claude's model is pre-trained, and it can classify tickets effectively with just a few dozen labeled examples, which significantly reduces the time and cost of data preparation. The meal-kit developer already holds roughly that amount. The next step is to define the categories clearly, write a classification prompt for the Claude API, and test it on historical tickets.